**Once Claude Desktop is installed on our isolated network, will it keep itself up to date like it does on my laptop at home?**

It can't. From an air-gapped network, Claude Desktop on third-party (3P) has no way to reach the update feed. For an offline deployment, set `disableAutoUpdates` to `true`.

Updating the fleet then becomes your job: download each new offline installer on a connected machine and distribute it through your MDM (mobile device management) system. The offline installer download URL for each platform redirects to the newest version whose rollout has completed, so that is where you pick up each new release before carrying it across the network boundary.